**What happens when I put a borderline wage or hour question to the Claude for Legal employment plugin?**

Wage/hour Q&A in the employment-legal plugin cites the rule but flags close calls for human review, so a borderline question comes back marked for a person to look at. The plugin's README attaches a warning to this: "Classification decisions have consequences."

The skill handles wage/hour or general employment questions, is jurisdiction-aware, and takes your question as its argument:

```
/employment-legal:wage-hour-qa [question]
```

The README also states that no country-specific or jurisdiction-specific legal advice is produced without outside counsel engagement on any close call or new jurisdiction.